# Formal review entries in the MCP SEP review queue

A formal review entry in the Model Context Protocol (MCP) SEP review queue links to the SEP's pull request in the specification repository, https://github.com/modelcontextprotocol/modelcontextprotocol. A SEP is a proposal submitted for Core Maintainer review. The rule also covers Extensions Track SEPs: they are proposed in the specification repository, not in an extension repository, so their formal review entries link there as well.